The `role` value in the Zoom Meeting SDK distinguishes attendees from hosts. According to the Meeting SDK triage intake in the Zoom plugin for Claude, `role=0` goes with joining a meeting as an attendee and `role=1` goes with starting a meeting as host. For the host case the intake adds a follow-up question: whether the developer has a ZAK (Zoom Access Key) when the platform or SDK flow requires one.